**We're moving a Claude Managed Agents task from a developer's terminal into CI. The "allow this tool?" prompt has no human behind it now, so I planned to hardcode yes. Fine?**

Make the default no. When nobody is watching a Managed Agents run, tool calls that paused for a decision should be denied.

The approval logic is code you supply, and it can take either of two forms: ask a person, or apply a rule of your own. Your terminal version did the first, and in CI there is no one to ask.

With the Anthropic Java SDK, denying means sending a `BetaManagedAgentsUserToolConfirmationEventParams` event that carries the paused call's ID in `toolUseId(...)` and `Result.DENY` in `result(...)`, through `client.beta().sessions().events().send(...)`. Paused calls are the tool-use events whose `evaluatedPermission()` holds `ASK`.